**Decision guide: which Claude effort level fits the task?**

The effort parameter on Claude Platform governs how many tokens Claude spends on a response. Work through these questions to pick one of its five levels. This is general guidance, and a model's own recommended levels take priority where they differ.

*Is the task simple, with speed and cost the main concerns?* Choose `low`. Subagents are a typical case. Token savings are significant and some capability is given up.

*Is it agentic work that has to balance speed, cost and performance?* Choose `medium`, which brings moderate savings.

*Does it involve complex reasoning or a difficult coding problem?* Choose `high`, where Claude spends whatever the task needs for excellent results. Agentic tasks fit here too.

*Will it run longer than 30 minutes with a token budget in the millions?* Long-running agentic and coding jobs of that kind are the use case for `xhigh`, which extends capability for long-horizon work.

*Does it call for the deepest possible reasoning and most thorough analysis?* That is `max`, whose only constraint on token spending is the output token limit.

Check model support before using the top two levels. Claude 4.7 and later models accept both `xhigh` and `max`. Claude Mythos Preview, Claude Opus 4.6 and Claude Sonnet 4.6 accept `max` without `xhigh`, and no other model supports `max`.

The highest level is not always the best choice. On Claude Sonnet 5.6, which supports all five levels, set the default `medium` explicitly first and test others on your own tasks. If `medium` falls short, try `high` and `xhigh` ahead of `max`, since `max` can consume many more tokens for no gain. At `low`, Claude Sonnet 5.6 uses fewer tokens but checks its work less.